**How a changed tool definition is reported**

Edit a tool's description between requests, or edit its `input_schema`, and the Claude API gives the same report for thinking blocks produced earlier. No separate label marks a description-only change. A developer tracing such a break on Claude Fable 5.1, one of the models that test replayed thinking against the prior conversation, should compare both parts of the tool across requests. In either case the preserved-thinking prefix check reports `prefix_binding_mismatch` with `pattern=tool_schema_changed`.